Two backend teams share the keys that sign their organization's requests, and they announce changes on a wiki page that is often out of date. A new team lead wants a history of key changes that does not depend on someone remembering to write a note.

The compliance activity feed in the Claude Compliance API logs request-signing key events under three activity types. `platform_signing_key_created` is logged when a new request-signing key is registered for the org. `platform_signing_key_rotated` is logged when an in-memory signing key is rotated. `platform_signing_key_deleted` is logged when a signing key is permanently deleted. He lists them together with the `activity_types[]` filter:

```http
GET /v1/compliance/activities?activity_types[]=platform_signing_key_created&activity_types[]=platform_signing_key_rotated&activity_types[]=platform_signing_key_deleted
```

To collect the full history, his script requests further pages until `has_more` is `false`.